**Q: My goal has been running a while in Claude Code. Can I check progress and how many tokens it has used?**

Run the `/goal` command with nothing after it:

```text
/goal
```

When a goal is active, the status lists five things: the completion condition you set, how long the goal has been running, how many turns have been evaluated, the current token spend, and the most recent reason from the evaluator, the model that checks your condition after each turn. If you look right after setting the goal, two of those will be missing, since the turn count and the reason appear only once the first evaluation has run.